After choosing the company's Google Cloud Storage bucket and saving, the admin of a ski resort's trail-conditions bot isn't sure that the change stuck. For a workspace on Enterprise Frontier Safeguards (EFS, in beta), the Claude Console has one label that answers this. Open the Workspaces page, bring up the workspace's side panel and read **Case review by**. The value **My organization** means that the save worked. Saving turns Anthropic Human Review off, and that can take up to 2 hours.

Any other value calls for a second save: open the workspace on the Data retention page and click **Save**, even though nothing was edited. If the Console won't allow that, or the label still doesn't read **My organization**, the admin contacts the Anthropic account team before sending real skier traffic to the workspace.